Version 0.116.0 of the `anthropic` package and version 1.46.1 of `streamlit` are the pair used in testing one of Anthropic's Code with Claude workshops. They appear as the pins `anthropic==0.116.0` and `streamlit==1.46.1` in the project's `requirements.txt`. The project, released under the Apache 2.0 license, is "Ship Your First Managed Agent" in the anthropics/cwc-workshops repository.